**Q: I thought zero data retention was the only way to get Claude Code under the BAA. Our developers sign in with Claude Enterprise. Do we really need it?**

Not necessarily. For Claude Code in the terminal with Claude Enterprise sign-in, and for Claude Code in the Code tab of Claude Desktop, there are two routes to eligibility under Anthropic's Business Associate Agreement (BAA):

1. The HIPAA configuration is applied. The Primary Owner applies it to Claude Code (local mode) and Cowork (local mode), as a separate step from enabling HIPAA.
2. Zero data retention (ZDR) is enabled, which is for qualified accounts.

Either one is enough. The ZDR-only rule does hold for Claude Code used with a Claude Console API key.